An organizer's conference tool, built as a Model Context Protocol (MCP) server, asks attendees which workshops they want. Each person needs at least one and may take two at most, a rule she currently states only in the prompt text.

The multi-select enum schemas of SEP-1330 (created 2025-08-11) can express this rule in an elicitation, which is a request for user input. Two optional number fields set the bounds: `minItems` is the fewest items to choose and `maxItems` the most.

```json
{
  "type": "array",
  "title": "Workshops",
  "minItems": 1,
  "maxItems": 2,
  "items": {
    "type": "string",
    "enum": ["Design", "Testing", "Writing"]
  }
}
```

Both fields exist on `UntitledMultiSelectEnumSchema` and on `TitledMultiSelectEnumSchema`, the variant with display names. SEP-1330 is Final and preserved as history; authoritative requirements live in the current MCP specification.